A file for creating an Amazon S3 bucket lands in the Downloads folder of an engineer at an auction house, beside old `.tf` experiments. His terminal is still signed in to whichever AWS account he used yesterday.

The file came from the Claude Console's **Connect storage** dialog. It sets up customer-owned storage for Enterprise Frontier Safeguards (EFS, in beta), which keeps a workspace's Sealed Safety Data in your own bucket. Two preparations apply to the CloudFormation and Terraform versions alike.

First, save the file in an empty folder. With Terraform this is essential, since it loads every `.tf` file in the folder, and his experiments would be loaded too.

Second, check the account:

```bash
aws sts get-caller-identity
```

Continue only if the output shows the AWS account intended for the bucket.